Two Claude Code errors in non-interactive `claude -p` runs and the Agent SDK map to interactive resume messages about a session's git worktree, its isolated checkout:

```text
Error: could not verify worktree <path> for this resume, so the resume was aborted...
Error: ...The worktree binding is kept.
```

The first corresponds to the interactive `Could not verify` message, and the second corresponds to `Could not re-enter`. Because both are `Error:` messages, Claude Code refuses the resume and stops.